**What supplies the transport for `DefaultAioHttpClient`**

When the Anthropic SDK for Python uses its `DefaultAioHttpClient`, the transport underneath is backed by aiohttp. The code for that transport comes from an outside library that was copied into the anthropics/anthropic-sdk-python repository on GitHub, a practice called vendoring. A reader looking for it will find it under `src/anthropic/_vendor/httpx_aiohttp/`, and the library in question is httpx-aiohttp.